**I'm new to enterprise analytics, so bear with me. What was actually going wrong that made Snowflake want to add AI to its platform?**

According to Anthropic's case study on Snowflake, enterprises collect massive amounts of data, but getting insights out of it often takes specialized SQL expertise and complex technical workflows. Data teams may spend days writing queries for basic analytics requests, so many of them face mounting backlogs while business users wait for critical insights. Snowflake's answer was to integrate AI capabilities into its platform so that people could explore data in natural language, while helping customers maintain the rigorous security and governance standards they require. Claude is the model Snowflake integrated into Cortex Analyst for this.